The `tools` entry for browser use in the Claude API has a `type` and no `name`:

```json
{"type": "browser_toolset_20260801"}
```

This one entry declares the browser use tool, through which Claude drives a browser that your application runs. The request goes out without a beta header. It applies to Claude Opus 4.8 and later, Sonnet 5 and later, Haiku 5.5, and Fable and Mythos models, but not to Managed Agents.